**Briefing: Anthropic's AWS announcements of December 3, 2024**

On December 3, 2024, Anthropic announced several changes connected to its expanded collaboration with AWS. The company said it had begun optimizing Claude models to run on AWS Trainium2, which it called AWS's most advanced AI chip, and that it was adding support for model distillation in Amazon Bedrock.

**Faster inference.** Claude 3.5 Haiku gained latency-optimized inference in Amazon Bedrock, in public preview and powered by Trainium2. According to Anthropic, turning on latency optimization could make inference up to 60% faster without compromising accuracy.

**Distillation.** Amazon Bedrock Model Distillation became available in preview for Claude 3 Haiku. Distillation brings the intelligence of a larger model to a faster, more cost-effective one. Anthropic said a distilled Claude 3 Haiku could reach Claude 3.5 Sonnet-like accuracy for specific tasks while keeping the price and speed of Claude 3 Haiku, its most cost-effective model from the previous generation.

**A price cut.** Claude 3.5 Haiku dropped to $0.80 per million input tokens and $4 per million output tokens on every platform that offered it: the Anthropic API, Amazon Bedrock and Google Cloud's Vertex AI. Anthropic's stated aim was to make the model more accessible for a wide range of use cases. The latency-optimized Trainium2 version had its own price of $1 per million input tokens and $5 per million output tokens.

**New compute.** Anthropic also said it was working with AWS to build Project Rainier, an EC2 UltraCluster of Trn2 UltraServers containing hundreds of thousands of Trainium2 chips.